Travis Bryant's first recommendation for sales teams using Claude Cowork is to put prep on a schedule, since scheduled tasks run themselves. The Anthropic sales leader adds that encoding the team's required format into the skill matters too: his forecast lands in the exact layout his leadership reads. As a starting point he suggests Anthropic's Sales plugin, which ships with baseline skills, including call prep, that are meant to be customized to match how a team actually works.